**Getting a full set of planning documents from one request**

To receive an executive dashboard, staffing and budget plans, an evaluation framework with indicators and data collection methods, a SWOT analysis with recommendations, a logic model running from inputs through activities and outputs to outcomes, and a program description with mission and goals, name each of them in the request to Claude. Before that list, say who the program serves, how many people take part each year, how it is structured and which outcomes it targets. Written this way, the request is an effective prompt for a program design toolkit in Excel.